**Q: I run Claude Desktop for our team against our own model provider. Can people tag a chat that isn't in a project? And can the provider see those tags somehow?**

Yes to both, through `usageTags`, a beta setting for third-party (3P) deployments that changed in Claude Desktop v19.28495.1 (2026-12-15). Two options matter here:

- With `chatsAndSessions`, people can tag chats and Code sessions outside projects.
- With `header`, a tag also goes to your model provider as a request header.

The same release made tags work in SSH sessions and WSL sessions too, so people who run Code on a remote host or in WSL can use them as well. Keep in mind that `usageTags` was marked beta in that release.